**`hints` in MCP sampling model preferences**

The `hints` array lets a Model Context Protocol (MCP) server suggest specific models or model families in a sampling request, which asks the client for an LLM completion. Each hint is treated as a substring that can match model names flexibly. Multiple hints are evaluated in order of preference. Hints are advisory, and the client makes the final model selection. Sampling is deprecated as of protocol version `2026-07-28`.

```json
{
  "hints": [
    { "name": "claude-3-sonnet" },
    { "name": "claude" }
  ]
}
```